**Getting an accuracy figure for a whole RAG pipeline with Claude as judge**

End-to-end accuracy for a retrieval augmented generation (RAG) system is the share of questions that receive a correct final answer. The Claude Cookbook RAG guide obtains it by running each question through the pipeline's answer function and having Claude Sonnet 5.5 grade the result against the dataset's `correct_answer` field. Two things come back: the accuracy ratio and a per-question list of true/false verdicts. In the guide's Python code this job belongs to `evaluate_end_to_end(answer_query_function, db, eval_data)`, called for the basic pipeline as follows:

```python
e2e_accuracy, e2e_results = evaluate_end_to_end(answer_query_base, db, eval_data)
```